**The negotiation advice I'm getting from Claude feels like it could apply to any company. How do I get something that fits our deal?**

Describe your position in more detail. For contract negotiations, three pieces of information make Claude's advice more relevant: what makes you valuable to the vendor, whether the deal is urgent, and what other options you have. You might say, for instance, that you need to sign this month, or that you have a competing vendor ready to go. Claude's recommendations become more useful as the details about your circumstances become more specific, and with them you get advice suited to your situation in place of generic guidance.